Private plugin marketplaces already marked automatic could begin installing once computers took the update of 2026-12-08. Claude Desktop v18.57950.1 dropped the commit SHA requirement for a marketplace that met three conditions: it lives in a private repository, has a credential, and installs automatically. Such a marketplace tracked the newest version from then on. In third-party (3P) deployments, these entries are kept in `allowedPluginMarketplaces`.